**Keeping up with unfollowed channels and your own promises in Slack**

Someone who wants digests of Slack channels they don't follow, a place for scratch questions, and follow-up on what they said they'd do can get all three from Claude. This works with no outside tools linked, although GitHub or an issue tracker can be connected as an option. Claude Tag, which is Claude in Slack, names this use case "Work from your own channel", and it is intended for anyone.